**When Zapier's influencer team built its dashboard with Claude Cowork, a person still checked the work before it went live, right?**

Correct. Matt Brown, Zapier's Senior Manager of Influencer Marketing, described a tight loop in which he reviewed outputs, requested changes and confirmed each iteration before deployment. Claude did the end-to-end development, he said: chart design, JavaScript and HTML code generation, layout decisions and debugging. The finished product is a live influencer marketing dashboard hosted on GitHub Pages and updated daily. It visualizes Zapier's reach, views, clicks and conversions against quarterly goals.